A program manager tracks a checkout redesign made of twenty smaller tickets and wants one place that shows how far the whole effort has come. In the Canopy build plan (`prompts/canopy/BUILD_PLAN.md` in Anthropic's archived GitHub repository riv2025-long-horizon-coding-agent-demo), that container is an epic, defined as a special issue type.

Issues are linked to an epic from the issue detail view or in bulk. The epic's progress is calculated from its child issues, so it follows the state of the tickets underneath it. Epics appear on a timeline in the roadmap view, each one has a color for visual identification, and an epic summary panel shows aggregate stats. The manager would create the epic, link the twenty tickets in bulk, give it a distinct color, and then read progress from the summary panel and timing from the roadmap.